A backend developer wrote a script that freezes Claude Code's configuration for the length of a session. It works for his own files, but when the company's administrator edits `managed-settings.json` on his machine, the script runs and the new policy applies anyway.

His script is a `ConfigChange` hook, which fires when a configuration file changes during a session. For the source `policy_settings`, covering `managed-settings.json` and files in `managed-settings.d/`, Claude Code still fires the hook when such a file on the machine changes. It ignores any blocking decision, whether exit code 2 or `"decision": "block"`. The rule ensures that enterprise-managed settings always take effect.

The hook remains useful for logging those edits. It won't see server-managed settings at all, since Claude Code doesn't run `ConfigChange` hooks when those arrive or refresh.